A server-side tool, among those Anthropic provides on the Claude API, asks for one step from the developer: declare it in the `tools` parameter. Claude handles everything after that, and the calls run entirely on Anthropic infrastructure, with no execution in the developer's application. Code execution is one such tool, and web search / fetch is another.